Version 6.28899.0 is the earliest release of Claude for Windows or Claude for Mac that can turn an artifact made by Claude into an app on the computer, and version 18.19841.1 is the earliest on Linux. A user on one of those versions or a later one, with an Enterprise, Team, Ultra, Max, Pro, or Free plan, is within the beta rollout of the feature named Install as app.